Before pointing Claude Commerce Agents at a platform such as Vertex AI, Bedrock, or Foundry, a deployment has to confirm that the platform carries every model it configures, not only the main one. The reason is that one client handles all the model calls. That client serves `model`, `memory_model`, and the merchant agent's `analysis_model`, so each of the three must be present on the platform the client points to.